Halfway through checking permissions for a florist's delivery-scheduling agents, Noor sees a refusal and can't say whether her latest edit caused it or an earlier one she forgot to revert. The agents belong to a self-hosted Claude Managed Agents deployment, and a Keycloak realm accepts the workload authorization grants that the deployment signs.

Each configuration-change test of such a realm follows a fixed cycle:

1. Make one change.
2. Have the test agent, whose user holds every scope's role, call a tool on the MCP server.
3. Check the session's deployment log for the result expected for that change.
4. Undo the change.
5. Confirm that the same call works.

Every call, including the one after the undo, needs a new session and a vault credential with every scope. Step 5 shows Noor that the realm works again before she makes the next change.